**Is it safe to tidy up old turns before the next request?**

Rewording a past message or swapping the tool list between Claude API calls changes what precedes Claude Fable 5.1's thinking blocks. Such a block stays valid only if everything ahead of it (system prompt, tools, all prior messages) remains as it was, a test called the prefix check. Failure does not always surface as a 400 error, so a successful response is no proof of a clean history. The safe practice is an append-only history: leave old turns alone and return each assistant reply unmodified, with its thinking blocks.